Round after round, a pub-quiz host bot resends the same long question bank to Claude with prompt caching in place. Its developer doubts that the cache is behaving as intended and has resorted to comparing logged requests by eye.

Cache diagnostics on the Claude API address this kind of question. In the C# SDK the request gains a `Diagnostics` property, and the value to set inside it is `PreviousMessageID`, the id of the previous message:

```csharp
Diagnostics = new() { PreviousMessageID = previousMessageId },
```

The spelling ends in a capital `ID`. No beta client is involved, because cache diagnostics run on `client.Messages.*`, with the `MessageCreateParams` from `Anthropic.Models.Messages`. Two other types accompany the feature, `CacheControlEphemeral` and `ContentBlockParam`. For the quiz bot, this means keeping the message id from one round so that the next round's request can pass it along.